The pre-delete checklist for an Amazon S3 storage destination in Enterprise Frontier Safeguards (EFS, beta) on Claude Platform has two items. First, wait until the `slab/` and `media/` prefixes are empty, checking both the top of the bucket and under `safeguards-data/`; deleting their contents too early loses data without warning. Second, keep Anthropic's access to the bucket until the delete of the storage destination has finished, because Anthropic looks in the bucket before completing it.